# Quick reference card: where EFS end customers are served

Use this card when offering Enterprise Frontier Safeguards (EFS) to end customers, that is, to your own customers. Offerings are classified as promptable or non-promptable, but the rule about where to serve end customers is the same for both kinds.

**General rule.** Serve every end customer from an external organization, and keep that organization separate from the one your company uses internally.

**Two exceptions.** These platforms replace the external organization with something else:

| Platform | Serve end customers from | Can both kinds of offering share it? |
|---|---|---|
| General case | An external organization | Yes |
| Claude Models on Google Cloud (Google managed) | A separate project | Yes |
| Amazon Bedrock | A separate account | Yes |

The dividing line runs between internal use and end-customer use. Promptable and non-promptable offerings do not have to be split from each other, so a product with both kinds on Amazon Bedrock needs one separate account, and the same product on Claude Models on Google Cloud (Google managed) needs one separate project.

**Before creating user profiles.** A non-promptable offering on a cloud platform has an extra first step: ask your account team which requirements apply, and do it before any user profile exists. Claude Platform on AWS is included in this step despite having Claude Platform in its name.

**Quick checks**
- Is any end customer served from the internal organization? Move that traffic out.
- Is the offering on Amazon Bedrock? Look for a separate account.
- Is it on Claude Models on Google Cloud (Google managed)? Look for a separate project.
- Is it non-promptable on a cloud platform? Confirm that the account team has answered.